**Inspecting the wrapper script after an inconclusive test**

Operators of Claude Code self-hosted environments, a public beta for Team and Enterprise plans, can customize sessions with a wrapper script, for example to mint per-session push or API tokens. That script is one place to look when an auto mode test of the server-side review, run with v2.1.341 or later on both runner and session, leaves no `auto mode server check` line in the log. The thing to verify is that the wrapper keeps file descriptor 3 attached.